**Questions and Answers About the Code Review Plugin**

*What is it?*
Code Review is a plugin for automated pull request review. The Claude marketplace on claude.com describes it as "Automated code review for pull requests using multiple specialized agents with confidence-based scoring." The agents work in parallel rather than one after another.

*How widely has it been installed?*
The install count shown on its claude.com marketplace listing was 438,525.

*What does confidence-based scoring mean in practice?*
Every finding gets a number between 0 and 100 that expresses confidence in it. The plugin posts only the high-confidence issues as comments, and the threshold that separates those from the rest is 80 by default.

*Is the threshold fixed at 80?*
No. Users can set a different confidence threshold by editing the command configuration. A higher threshold means a finding needs a higher score before it is posted, and a lower one admits findings that the default would have held back.

*Can the review concentrate on a particular concern?*
Yes. The focus areas are also customizable, and the listing names three of them: security, performance and accessibility. They are changed in the same way as the threshold, through an edit to the command configuration.

*Which command starts a review?*
The command is `/code-review`. Run on any pull request branch, it launches the whole automated process, which ends with feedback posted directly to GitHub.